Looking up the server's own name and reading an MCP resource (data a server exposes under a URI) are both possible from inside a FastMCP tool, says the Python MCP Server Implementation Guide in the mcp-builder skill of `anthropics/skills`. The tool needs a `ctx: Context` parameter, imported with `from mcp.server.fastmcp import FastMCP, Context`, which FastMCP can inject automatically. Resources are then read with `ctx.read_resource(uri)`, and server configuration is reached through `ctx.fastmcp.name`, which holds the server name.